**Partial reasoning can't be rebuilt by hand**

A developer might hope to resume Claude's interrupted reasoning by placing the incomplete `thinking` block in the next Claude API request. That isn't possible: the block is unsigned, it's absent from `content`, and sending it back isn't allowed. This is how unfinished thinking behaves with Resumable Messages turned on, where continuation depends on the token alone.